A round of a hillclimb eval might rework the tools, the code, a skill or the system prompt. Each of those four has a matching string in the hillclimb/v2 schema for `state.json`: `"tools"`, `"code"`, `"skill"` and `"system_prompt"`. No other value is defined. The string goes on the object for that version, the `Variant`, in its optional `target` field.

```json
{ "id": "v2", "target": "tools" }
```